# Decision guide: which Claude Code version setting do you need?

Three similarly named settings constrain Claude Code versions. They differ in what they block and where they can be set.

| Goal | Key | Where it works |
| :- | :- | :- |
| Keep updates from installing an older version | `minimumVersion` | User, project, local or managed settings |
| Refuse to start on an older version | `requiredMinimumVersion` | Managed settings only |
| Refuse to start on a newer version | `requiredMaximumVersion` | Managed settings only |

**Choose `minimumVersion` when the concern is what gets installed.** Background auto-updates and `claude update` won't go below it, but it constrains updates only. An individual can set it, with a string such as `"2.1.323"`. When an organization sets it in managed settings, user and project settings can't override that minimum.

**Add `requiredMinimumVersion` when old versions must not run.** An older Claude Code exits at startup and directs the user to update through the organization's approved method. Because the check happens only at startup, sessions already in progress continue.

**Add `requiredMaximumVersion` when new versions must not run.** It blocks startup above the ceiling, and on native and npm installs it also makes background auto-updates and `claude update` skip versions above it.

Both `required` keys need Claude Code v2.1.163 or later and take a three-part version such as `"2.1.285"` or `"2.1.345"`. Putting either one in `.claude/settings.json`, or any other non-managed file, does nothing, and no warning appears. All three keys are unset by default, and all three ignore a value that isn't a valid version.